# Troubleshooting decision log entries in Claude Cowork

These entries apply when Claude Cowork turns chat threads or email chains into entries in a decision log kept in a working folder such as `Decisions/`.

**The entry retells the argument.** Ask for what was "actually decided". This wording directs Claude past the deliberation to the outcome, the owners and the open questions.

**The entry reads as though everyone agreed, although they didn't.** Add a request for what is "still open or contested". Disagreement then stays visible in the record, and the team knows what still awaits a call.

**The structure or tone doesn't match the team's other entries.** Put an example that you like into the working folder. Claude matches its structure and voice.

**You can't tell which lines to check.** Add "flag anything you're not confident about" to the prompt. The flags show where to look first during review.

**A connector isn't an option for the tool that holds the conversation.** Export the email chain or paste the thread into a file, then drop it in the working folder. A text export such as `pricing-thread-export.txt` or a PDF such as `vendor-email-chain.pdf` serves this purpose.

**A scheduled task can't reach the folder on your computer.** Scheduled tasks, which you set up by asking Claude or by opening Scheduled in the sidebar, can use a local folder only while the computer is on and awake with the Claude desktop app open. Check all three conditions for the time the task is due to run.